**The specialist pattern for code changes**

The specialist pattern in Claude Managed Agents (beta) divides a code change among a lead agent and narrowly defined helper agents in one multiagent session. The lead makes the change itself. It sends one review brief to several read-only reviewer threads and gives a test writer a self-contained brief. When reports arrive, the lead de-duplicates the findings and checks each against the code. The fix and the summary stay with the lead. An example lineup uses `claude-opus-5-6` for the lead and `claude-sonnet-5-6` for the reviewer and the test writer.